How an agent in the Claude Managed Agents beta gets a key to a non-MCP API or CLI depends on where its tools run. With a self-hosted sandbox (tool execution in your own infrastructure or VPC), substitution from a vault does not fit, so write a custom tool and leave the secret with the host. Where it does fit, store the key in a vault and have it substituted at egress. The credential type for that approach is `environment_variable`.